An application on the Claude API may already condense its conversations by swapping the entire history for a summary it generates. In that situation, staying with your own summarizer is a fitting choice over server-side compaction (beta). Three pieces remain the developer's job: the call that summarizes, the prompt for it, and the rewriting of history. The summary returns to Claude as the developer's own message, with no beta header or parameter involved.